Over lunch, an operations lead at a ski resort moved a Claude project from "winter rentals" to "summer biking". That afternoon's usage report still says "winter rentals", and she is drafting a script to write the label again every hour until it sticks.

The label is a project tag, set through Claude Platform's Admin API for project tags (in beta, with the beta header `ce-project-tags-2026-10-09`). Reports don't always reflect a tag change right away. For a while after an edit, a report can show the tag's previous value or no value at all.

Because her change is recent, the step to take is to wait and check the report again later. If the change weren't recent, she would look at other causes: usage that came before the tag, usage with no project, or an upgraded project.